Nadia wrote a personal hook that stops Claude Code from running risky commands in her repository. It works from her terminal, but it never fires when a company app starts Claude Code for her. Her administrator says that every lock is on.

One explanation is `strictPluginOnlyCustomization` in parent settings, which are the settings an app passes when it launches Claude Code. On machines with `parentSettingsBehavior: "merge"` deployed, any host process can supply them, including Claude Desktop, an Agent SDK application, or an IDE extension. This key makes Claude Code ignore the developer's own customization, including protective hooks.

It passes the parent-settings filter regardless of any `allowManaged*Only` lock, and no lock blocks it. The administrator cannot fix Nadia's case by adding a lock, so the next step is to check whether the launching app sends the key.